A vendor reporting what its identity provider or authorization server can or cannot implement is contributing deployment experience, which is in scope. A user asking to be walked through configuring one particular identity provider product, step by step, is asking for something out of scope. This line is drawn by the Model Context Protocol's Authorization Interest Group, whose discussions stay at the level of patterns.